Mei-Ling leads engineering at a logistics firm. Her repositories contain a `.env` file and a `secrets` folder, and she wants one company-wide starting policy for Claude Code that covers those paths and that developers can't loosen.

A `managed-settings.json` file, which Claude Code applies above user, project, and local settings, does this:

```json
{
  "permissions": {
    "deny": [
      "Read(./.env)",
      "Read(./secrets/**)"
    ],
    "disableBypassPermissionsMode": "disable"
  },
  "allowManagedPermissionRulesOnly": true
}
```

The `deny` array adds two `Read` deny rules. The `disableBypassPermissionsMode` entry turns off `bypassPermissions` mode. The top-level `allowManagedPermissionRulesOnly` key limits which permission rules from user, project, and local files and from `--allowedTools` apply.

Mei-Ling should know the gap that remains: with `Read` rules alone, programs such as scripts and MCP servers can still open the denied files.